# Review of a runbook for correcting a Helm MCP tunnel's domain

The draft below targets a Claude Enterprise MCP tunnel on Helm, without Argo CD, whose server certificate comes from the tunnel's setup component. `values.yaml` already has the right `tunnel.domain`.

```bash
kubectl -n mcp-tunnel patch secret mcp-tunnel -p '{"data":{"tunnel-domain":null}}'
# now look up the chart version and digest
helm upgrade mcp-tunnel \
  oci://us-docker.pkg.dev/anthropic-public-registry/charts/tunnel:<chart-version>@<chart-digest> \
  -n mcp-tunnel \
  -f values.yaml
```

**Ordering.** The patch is right, but the lookup comes too late. Removing `tunnel-domain` blocks new pods from starting until setup passes. Build the upgrade command with the recorded version and digest beforehand, so it can run immediately after the patch.

**Missing flag and checks.** The upgrade needs `--set setup.force=true` after `-f values.yaml`, followed by two chained commands:

```bash
helm upgrade mcp-tunnel \
  oci://us-docker.pkg.dev/anthropic-public-registry/charts/tunnel:<chart-version>@<chart-digest> \
  -n mcp-tunnel \
  -f values.yaml --set setup.force=true &&
  kubectl -n mcp-tunnel rollout status deployment/mcp-tunnel &&
  kubectl -n mcp-tunnel get pods -l app.kubernetes.io/component=gateway
```

**No restart.** The draft stops at the upgrade, which may leave the existing pods in place. After setup passes, any rollout is over, and the gateway pod listing shows nothing `Terminating`, add:

```bash
kubectl -n mcp-tunnel rollout restart deployment/mcp-tunnel
```

**Failure handling.** State that a setup error gets corrected and the command repeated. Also note that setup needs no valid setup token here unless one was obtained for the correct tunnel.

**Scope.** Mention that research preview tunnels can use this runbook only from release 3.0.0, and that another install name replaces `mcp-tunnel` throughout.